**Q: I was planning to copy the important schema details into both SKILL.md and my reference files, just so Claude can't miss them. Good idea?**

Anthropic's skill-creator guide, in the plugin-dev plugin, advises against it. Information should live in either `SKILL.md` (the skill's required instruction file) or the files in `references/` (documentation loaded as needed), not both.

The guide divides the material this way: `SKILL.md` keeps only essential procedural instructions and workflow guidance, while detailed reference material, schemas and examples move to references files. Detailed information should stay in `SKILL.md` only when it is truly core to the skill. The stated reason is that this keeps `SKILL.md` lean while making the information discoverable "without hogging the context window."